**When do I have to show sources for content Claude pulled in with web fetch? Does it matter if I edit the text first?**

It does matter, and there are two cases. If you display the Claude API output directly to end users, include citations to the original source. If you modify the output before display, for instance by reprocessing it or combining it with material of your own, decide how to display citations in consultation with your legal team.

For the direct case, remember that the web fetch tool has citations disabled by default. Add `"citations": {"enabled": true}` to the tool definition so that Claude can cite specific passages from the documents it fetched.